**`claude --version` and `claude update` before trying Code Mode**

`claude --version` prints the installed Claude Code version, and `claude update` moves it forward. Run them in that order before trying Code Mode, the experimental Claude Code feature in which Claude writes JavaScript that makes several tool calls in one step. Code Mode needs v2.1.323 or later, and some setups need more, such as v2.1.331 with a cloud provider. Update only if your version falls short. On the `stable` release channel, the update may not reach the required version; then wait for `stable` to catch up or switch to `latest`.

```bash
claude --version
claude update
```